# How to Set Up Claude Code Action to Respond to @claude Mentions

Claude Code Action, from the GitHub repository anthropics/claude-code-action, can act as an interactive assistant on pull requests and issues. The mode that does this is Interactive Mode, also known as tag mode.

**1. Note the feature's status.** The mode descriptions appear in the project's experimental features documentation, `docs/experimental.md`. It states that experimental features are not supported for production use, are considered unstable, and may be changed or removed at any time.

**2. Add the step.** The minimal step references the action and passes a single input, the API key:

```yaml
- uses: anthropics/claude-code-action@v1
  with:
    anthropic_api_key: ${{ secrets.ANTHROPIC_API_KEY }}
    # No prompt needed - responds to @claude mentions
```

**3. Leave out `prompt`.** The step needs no `prompt` input, since it responds to @claude mentions. Adding one would change its behavior, because a provided `prompt` makes the action run in Automation Mode (agent mode) instead.

**4. Do not look for a mode setting.** The action's automatic mode detection reads the workflow context and picks between Interactive Mode and Automation Mode, which removes the need for manual mode configuration.

**5. Mention @claude in a comment.** The mode is meant for interactive code assistance, Q&A and implementation requests, so the comment can ask a question or request a change. In tag mode the action creates a tracking comment with progress checkboxes, and it has full implementation capabilities.